**`OTEL_LOG_USER_PROMPTS` in the Claude Agent SDK**

`OTEL_LOG_USER_PROMPTS=1` is an opt-in environment variable that adds prompt text to the OpenTelemetry data a Claude Agent SDK agent exports. The text lands in two places: on `claude_code.user_prompt` events, and on the `claude_code.interaction` span, which wraps a single turn of the agent loop when beta tracing is enabled. Prompt text is not recorded by default. Leave the variable unset unless the observability pipeline is approved to store the data the agent handles.